Claude Opus 5.5 (`MODEL = "claude-opus-5-5"`) is the model that the Claude Cookbook's chief of staff notebook sets for Claude Agent SDK plan mode in Python, because Opus excels at complex planning tasks. Opus also prefers explicit information, so the plan prompt states the company context outright and tells the agent not to ask clarifying questions:

```text
- Current engineering team: 25 people (Backend: 12, Frontend: 8, DevOps: 5)
- Monthly burn rate: ~$500K, Runway: 20 months
- Senior Engineer compensation: $180K-$220K + equity
```